Watching the terminal to see whether Claude Code needs you is avoidable. A hook, which is a shell command that Claude Code runs at a lifecycle point, can send a desktop alert whenever Claude is waiting for input or permission. To be alerted for every notification type, leave the `matcher` empty; to narrow it, put a specific notification type there. The event to attach this hook to is `Notification`.